A maintainer is reviewing a newcomer's pull request that adds a test calling the real Claude API to the Claude Agent SDK for Python. She wants a standard to review it against.

The e2e-tests README sets out five guidelines for new end-to-end tests. Each test should be marked with the `@pytest.mark.e2e` decorator; `python -m pytest e2e-tests/ -v -m e2e` runs only tests with that marker. It should use the `api_key` fixture to ensure an API key is available. Prompts should stay simple to minimize costs, since the calls are billed. The test should verify actual tool execution, "not just mocked responses". Finally, any special setup requirements should be documented in the e2e-tests README itself. The maintainer notices that the new test lacks the decorator and asks the author to add it.